**Three questions about how policy arrives**

After a merger, Santiago inherits a tangle: Claude Code policy comes from more than one place, a host supplies settings of its own, and a nightly script rewrites the policy file on each machine. He needs to know which setting addresses each problem.

Claude Code offers three delivery keys for managed settings, the policy an organization deploys to developers:

- `managedSourcesBehavior` decides whether Claude Code applies one managed source or composes every one of them. It fits his multiple policy locations.
- `parentSettingsBehavior` decides whether host-supplied parent settings merge under the managed policy.
- `policyHelper` is an executable that computes managed settings at startup, which is the candidate to replace his nightly script.

Each of the three is managed-only. Claude Code reads them from a managed source, and adding them to user or project settings files has no effect.